Opening a new shell means that a Claude API key exported in an earlier shell session is not set there, because the export applies to the current shell session. Within that session, the Anthropic SDK and Anthropic's `ant` CLI read the key automatically, so it serves in place of a CLI sign-in. The variable that they read is `ANTHROPIC_API_KEY`:

```bash
export ANTHROPIC_API_KEY="sk-ant-..."
```